To see whether a HubSpot deal is stale, Claude needs to know where each value is stored. The close date is in `closedate`, the stage in `dealstage`, the deal size in `amount`, the agreed next step in `hs_next_step`, and the last activity in `notes_last_updated`. Contacts are read from deal associations and notes from the notes on the deal. This HubSpot naming is the one used by the deal cleanup checklist of `crm-autopilot`, a skill in Anthropic's small-business plugin.